**We installed a new line partway through the year. I'd guess that flatters it in a twelve-month downtime ranking. Does Claude for Manufacturing account for that?**

Your guess is right, and the plugin addresses it. The bad actor mode of its breakdown-diagnosis skill, which ranks assets by downtime minutes and failure count, notes that an asset commissioned two months into a twelve-month window will look better than it is.

To counter this, the mode tells Claude to state the time window and to check that every asset has data across all of it. Where an asset falls short, Claude is to report its actual coverage rather than its apparent total.